**Reference notes: reviewing against a standard in Claude for Financial Advisors**

Some parts of the Claude for Financial Advisors plugin for Claude Cowork measure one thing against another. Each entry below gives the item examined and the yardstick applied.

**compliance (skill)**
- Item: any client-facing message or material, including emails, letters, newsletters, social posts, website copy, presentations, reports and proposals.
- Yardstick: the SEC rules that govern investment advisers.
- The skill can write such material as well as review it.

**compliance-scan**
- Item: a single piece of client-facing content.
- Yardstick: the seven general prohibitions of the Marketing Rule, plus specific content rules on matters such as performance, testimonials, third-party ratings and promissory language.

**compliance-lookup**
- Item: one thing that the compliance skill needs checked, such as who the author of a testimonial is to the firm in terms of client status, relationships and conflicts.
- Yardstick: one connected system.

**titling-compare**
- Item: the way a household's accounts are actually titled and beneficiaried.
- Yardstick: what the household's estate plan intends.
- The comparison proceeds row by row and returns a comparison table together with categorized mismatches.

Comparing and presenting information is Claude's share of the work in this plugin, alongside gathering, organizing and summarizing it. The advisor is the one who exercises judgment, makes the recommendation and gives the advice. The plugin is for financial professional use only and is not investment, legal, or tax advice.